An additional install, meaning one more deployment of the tunnel stack for a Claude Enterprise MCP tunnel that already exists, is verified through its own log. Repeat the member's test tool call until `mcp-proxy` on this install records `request completed` with status `200` or `202`. On Docker Compose, run the check against the new install within 2 minutes of each call:

```bash
docker compose logs --since 2m mcp-proxy | grep "request completed"
```